**Will `age` refuse if my output file already exists?** *I back up self-hosted Claude Managed Agents before each upgrade and have always assumed that reusing `backup.age` would fail safely.*

That assumption is wrong. The `age` encryption tool overwrites existing files, so a reused name replaces your earlier database backup. Always choose a file name that isn't taken.

The upgrade commands for Kubernetes and for Docker Compose both write to this pattern:

```
cma_server-<old-version>.dump.age
```

Fill `<old-version>` with the number of the release you're leaving, which appears in the name of the archive you installed from. Moving off 0.15.0, for example, gives `cma_server-0.15.0.dump.age`. Check that no file with that name is already in the directory before you run the backup.